# Code review: tool handling in an MCP host application

The change under review belongs to an AI application acting as a Model Context Protocol (MCP) host on protocol version 2026-07-28. A host holds one MCP client per MCP server. Both functions are Python-style pseudo-code.

```python
async def handle_tool_call(conversation, tool_name, arguments):
    client = app.find_mcp_client_for_tool(tool_name)
    result = await client.call_tool(tool_name, arguments)
    conversation.add_tool_result(result.content)

async def follow_tool_changes(client):
    async with client.listen(tools_list_changed=True) as sub:
        async for _event in sub:
            tools_response = await client.list_tools()
            app.update_available_tools(client, tools_response.tools)
```

**`handle_tool_call`: approved.** Once the language model decides to use a tool, the application's job is to intercept the call, route it to the right server, execute it, and hand the results back within the conversation. The lookup `app.find_mcp_client_for_tool(tool_name)` does the routing, `client.call_tool(tool_name, arguments)` executes the tool, and `conversation.add_tool_result(result.content)` returns the output to the model. This path gives the model real-time data and the ability to act in the external world.

**The refresh in `follow_tool_changes`: approved.** A client typically reacts to `notifications/tools/list_changed` by sending a new `tools/list` request with the standard `_meta` fields. The notification is the signal, and the list request fetches the updated tools. Calling `client.list_tools()` on each event creates the refresh cycle that keeps the client's understanding of available tools current.

**Freshness: changes requested.** After startup, this loop is the only place where the tool list is refreshed, so the code assumes that every change produces an event. MCP notifications are best effort. Nothing guarantees that each one is sent or received, and transport reconnects are a particular risk. Please also poll by calling `client.list_tools()` independently of the stream, so that a missed notification does not leave the tool list stale.